Before real traffic flows, a platform using Enterprise Frontier Safeguards (EFS, in beta) on Claude Models on Google Cloud (Google managed) confirms that a request reaches its own Cloud Storage bucket. It sends one test request and then lists the bucket with the gcloud CLI:

```bash
gcloud storage ls --long --recursive gs://YOUR_BUCKET_US/slab/
```

A few minutes should be enough for a new file to show up. The location being listed is the bucket's `slab/` prefix.